The `cost-optimize` command of the Claude API skill is the first step in automating cost work in Claude Code. It profiles where tokens go and applies the cost levers in order, caching first:

```text
/claude-api cost-optimize
```

The search command follows, run in the directory that holds the evaluation:

```text
/claude-api hillclimb
```

Anthropic measured the first lever on tau2-bench retail with earlier models. The cache breakpoints that `cost-optimize` produced cut cost per task, and the pass rate fell by less than the spread of identical runs.